Looking for last month's hosted sessions on your new Claude Managed Agents server turns up nothing, and no import can bring them over. The same holds for resources: every agent, skill, vault credential, and memory store has to be created a second time, and the client needs the resulting IDs in place of the old ones. The Claude Console won't list any of them afterward; the server's own console does. The cause is the separate database that each self-hosted Claude Managed Agents server keeps.